A small game studio wants Claude to query its internal bug tracker, which sits on an office server. The lead programmer has several workspaces in the Claude Console and wonders where the connection gets registered.

He needs an MCP tunnel, a Claude Platform feature in research preview that links Claude to a private MCP (tool) server. Each tunnel belongs to one workspace, so the choice comes first. The steps are:

1. Open the MCP tunnels page in the Claude Console at `platform.claude.com/workspaces/default/resources/mcp-tunnels`.
2. Select the intended workspace in the workspace picker in the sidebar.
3. Click **New tunnel** and give it a name.

For a local Docker Compose test with manual credential provisioning, where he copies the domain and token by hand, he leaves **Set up programmatic access** off.